Mei works in finance at a company where an administrator decides which add-ons staff can install. She read about preparing next week's meetings with Claude Cowork, went to add the Productivity plugin, and found it wasn't available to her yet. She assumed she would have to wait for IT.

She doesn't. The Productivity plugin, with its /start skill, is an optional step in the Claude Cowork week-ahead workflow. When an admin manages plugins and it isn't available yet, she can skip it, because the week-ahead prompt works without it. Mei adds connectors for her tools, sets a Week-of folder as her working folder, and asks Claude directly to look at next week's calendar, pull context for each meeting, draft one-paragraph agendas, flag the three meetings she most needs to prep for, and write everything to one document.